During code review on a music-theory practice app, a junior developer spots an odd dated string in a Claude request and proposes deleting it as leftover clutter:

```python
betas=["thinking-display-titles-2026-12-01"],
thinking={"type": "adaptive", "display": "titles"},
```

The string has to stay. It is a beta header, passed here through the Python SDK's `betas` argument on `client.beta.messages.stream`. Beta headers unlock experimental features and new model capabilities before those become part of the standard Claude API. This one enables thinking titles, the short lines that tell the app's students what Claude is working on while it reasons. Since the feature is still in beta, each streamed Messages API request needs the header, and a request that uses `"titles"` without it returns a 400 error.